**Domain capture and new sign-ups**

Domain capture is the Claude Enterprise organization setting that allows no non-Enterprise accounts on a verified company domain, and it governs new accounts as well as existing ones. Once it is enabled, any new Claude account created on the domain goes directly through single sign-on (SSO) and into the organization's Enterprise workspace. No personal account is created along the way. The setting can't be reversed after an admin turns it on.